Technical debt compounds when teams keep adding workarounds so that they never have to touch core legacy code. If the same organization also lacks documentation, test suites and transition plans, and only its retiring experts hold the knowledge of how the systems work, it fits a specific description. In the example maturity model given by Anthropic's code modernization playbook, those traits belong to Ad hoc, the first of four levels.